A short streamed greeting followed by a long, non-streamed report is allowed within one Claude API message thread (beta). The first turn can set `stream` and a small `max_tokens`, and the next can skip streaming and raise the limit, with no new thread required. Changing `stop_sequences`, `metadata` or `service_tier` between turns is equally fine, as is changing other fields that the message threads documentation leaves unnamed. Parameters that may vary like this are called free fields, as opposed to create-only and fixed fields.